An ID that begins with `mcpd_` identifies a connector's listing in the connector directory. A script that has already read a Connector Request or a Connector Request Block holds this value in the `directory_connector.id` field and can reuse it to find out who asked for the connector. It goes into the URL as the `directory_connector_id` path parameter of List Connector Request Requesters, an endpoint of the Claude API's beta Connectors API, which serves Claude Enterprise organizations that do not have HIPAA readiness enabled.